**kube-router in k3s and pings from Claude Managed Agents sandboxes**

kube-router in k3s is one of the Kubernetes network plugins that let pings bypass network policies. For self-hosted Claude Managed Agents on such a cluster, code running in a sandbox pod can place data in a ping and send it to any address. `egress.mode`, the `cma-values.yaml` setting for what sandboxes can reach, does not prevent this: the gap exists under `closed`, `gateway` and `publicInternet` alike.